"Step 2 tells me to open a screen that we don't have." The message comes from a developer at a solar-panel installer whose quoting assistant runs on Claude through Amazon Bedrock. She was following Anthropic's general instructions on keys for its enterprise safeguards and got stuck.

The mismatch has a simple cause. In Anthropic's guide to Enterprise Frontier Safeguards (EFS), the pages other than the Bedrock setup page describe the Claude Console. EFS on Amazon Bedrock, which is in beta, is accessed and configured through AWS instead, so Console instructions are the wrong map for her deployment.

For keys she should switch to AWS's setup guide at https://docs.aws.amazon.com/bedrock/latest/userguide/anthropic-efs-enterprise-data-controls.html. The same switch applies when she reaches storage and Safety Cases, since AWS's guide is the one to use for those topics on Bedrock as well.